Users of a meditation app report that the Claude login screen now shows the site's hostname where the app's name and lotus logo used to be. That morning the developer had uploaded a redesigned logo in the Claude Console.

This is expected behavior for a live app using Sign in with Claude, which is in beta. Certain edits save immediately and return the app to review: a new name, logo, or homepage, and a new redirect URI (the address the browser returns to after sign-in) unless the domain rules exempt it, as they do for one on `localhost`. While that review runs, people can usually keep signing in, but the homepage's hostname stands in for the app's name and logo. A changed homepage hostname is stricter, limiting sign-in to test users until Anthropic approves it.